When an admin edits a group in Microsoft Entra and the change has not yet appeared in Claude Enterprise, the delay can be normal: Entra's SCIM changes arrive roughly every 40 minutes. To avoid waiting for the next cycle, the admin can start a sync on demand, accepting that a large sync may take a while. The control for this is "Sync" in the Directory sync (SCIM) area of Organization settings → Organization and access.